**A customer's access token leaked. There's no refresh token on this connection, so reapproving will replace it and kill the old one, yes?**

Reapproving gives you a new access token, but it doesn't revoke the leaked one. In Linked billing with Claude Platform OAuth (beta), unlink the customer first, which makes the connection's OAuth tokens stop working, and then send them to approve again.

A leak is the exception. An active connection has no refresh token when the customer didn't approve the `offline_access` scope, and for such a connection the ordinary rule is not to unlink. When you simply need a new access token, send the customer to approve again with the same `scope` and leave the connection in place.